`option.WithFederationTokenProvider` configures the Anthropic Go SDK (`github.com/anthropics/anthropic-sdk-go/v2`) for Workload Identity Federation. It takes two arguments: a token provider and an `option.FederationOptions` value holding the rule, organization, service account and workspace IDs. Below, `fetchJWTSVID` is a `func(ctx context.Context) (string, error)` returning a SPIFFE JWT-SVID, the workload's signed identity token. Once the client exists, `client.Messages.New` is called in the ordinary way.

```go
client := anthropic.NewClient(
	option.WithFederationTokenProvider(fetchJWTSVID, option.FederationOptions{
		FederationRuleID: os.Getenv("ANTHROPIC_FEDERATION_RULE_ID"),
		OrganizationID:   os.Getenv("ANTHROPIC_ORGANIZATION_ID"),
		ServiceAccountID: os.Getenv("ANTHROPIC_SERVICE_ACCOUNT_ID"),
		WorkspaceID:      os.Getenv("ANTHROPIC_WORKSPACE_ID"),
	}),
)
```